After a storm, a childminder in Cardiff finds roof tiles on her lawn. She wants to weigh up a few local roofers side by side and then phone one. With the Checkatrade plugin, which connects Claude to a UK network of tradespeople, she gives her postcode and describes the missing tiles in plain English.

Claude returns ranked local results. They come with star ratings, review counts, Checkatrade badges, contact numbers and direct profile links. These details are there so that the user can compare trades and get in touch. She can check each roofer's star rating against the number of reviews, follow a direct link to a profile, and ring the contact number of the one she prefers.